Yuki writes long, careful prompts in Claude Code for a firmware project and often needs to move a sentence or swap out a phrase. Holding the arrow keys feels slow to someone who edits C in Vim all day, and she wants to know how much of her muscle memory would carry over.

Claude Code's Vim mode, a Vim-style editing mode for the prompt input, supports part of what she knows. It offers a subset of NORMAL-mode and VISUAL-mode motions and operators, including:

- `hjkl` for navigation
- `v` and `V` for selection
- `d`, `c` and `y` combined with text objects

Because it is a subset, Yuki shouldn't expect every Vim command to work. She turns the mode on through `/config` → Editor mode, or by setting `editorMode` to `"vim"` in `~/.claude/settings.json`.